**Reading the date at the end of a Claude API beta name**

Experimental features of the Claude API are requested by a beta name, sent in the `anthropic-beta` header or through the client SDK's `betas` parameter. These names typically take the form `feature-name-YYYY-MM-DD`. The left part is the feature's name with hyphens between its words. The right part gives the year, the month and the day, in that order, on which the beta was released.

Two real names show the convention at work. In `context-management-2025-06-27`, the context editing beta, the last three groups read as June 27, 2025. In `agent-memory-2026-07-22`, the beta header for `/v1/memory_stores` endpoints, they read as July 22, 2026. A reader who compares the two suffixes learns that the context editing beta was released more than a year before the agent memory beta.

The convention has a limit: it describes what is typical and guarantees nothing. A developer can use it to interpret a name that is already documented, but not to construct one. Knowing a feature's title and roughly when it appeared is not enough, because the API needs the exact name that the feature's documentation states.

The date also records only the release. Betas are experimental, and one may get breaking changes with notice, be deprecated or be removed. Updates to beta features are published in the Claude Platform release notes, which is where a team tracks them. A problem in production goes through a different channel, support, at https://support.claude.com/.